**Where did my `thinking` block go?**

*Claude Opus 4.5, Messages API. `thinking.type` is `enabled`, the last message is a partial `assistant` turn, the call succeeds, and no thinking comes back. I assumed a bad combination would throw.*

This combination doesn't throw. The partial `assistant` message at the end of `messages` is a prefill, text that Claude continues. On Claude 4.5 and earlier models, pairing a prefill with extended thinking (`thinking.type` set to `enabled`) causes no error. The API treats thinking as off for that request, which is why the response contains no `thinking` block.

It differs from two other prefill limits on those models: trailing whitespace and `output_config.format` each produce a 400 error. To avoid having thinking treated as off, remove the prefill and end `messages` with a `user` message.